If the task description of a Claude Managed Agents (beta) outcome asks for one thing and its grading rubric demands the opposite, the two are fundamentally mismatched. In that situation the session moves to `idle`. The mismatch between rubric and task is reported on the `span.outcome_evaluation_end` event, where the `result` field is set to `failed`.